`usage.cache_creation` in the Anthropic Python SDK splits cache writes into `ephemeral_1h_input_tokens` and `ephemeral_5m_input_tokens`, which bill at 2x and 1.25x the input price. Both count as 0 when `cache_creation` is missing. This function prices one response at Claude Opus 5.5 list prices per million tokens; other models need different values.

```python
INPUT, CACHE_READ, OUTPUT = 4.00, 0.20, 20.00  # claude-opus-5-5

def request_cost(response):
    usage = response.usage
    cache_writes = usage.cache_creation
    writes_1h = cache_writes.ephemeral_1h_input_tokens if cache_writes else 0
    writes_5m = cache_writes.ephemeral_5m_input_tokens if cache_writes else 0
    return (
        usage.input_tokens * INPUT
        + writes_1h * INPUT * 2.0
        + writes_5m * INPUT * 1.25
        + (usage.cache_read_input_tokens or 0) * CACHE_READ
        + usage.output_tokens * OUTPUT
    ) / 1_000_000
```